**I want to remove the display name from an External Storage. Sending `"display_name": ""` should blank it out, right?**

An empty string isn't a valid value. On the Claude API's beta Update External Storage endpoint, `display_name` has a minimum length of 1 (and a maximum of 255), so `""` falls outside what it allows. The way to clear the name is null. Send this body to `POST /v1/organizations/external_storage/{external_storage_id}`:

```json
{
  "display_name": null
}
```

Write `null` as the JSON literal, without quotes. Clearing works whatever status the External Storage, the bucket in your organization's own cloud account, is in.